The `policy-monitor` skill in Anthropic's privacy-legal plugin (claude-for-legal repository), which finds gaps between a privacy policy and actual practice, instructs Claude to close its output with a next-steps decision tree. The tree is defined in the `## Outputs` part of the plugin's CLAUDE.md configuration file. It has five default branches: draft the X, escalate, get more facts, watch and wait, and something else. The skill calls these "a starting point, not a lock-in" and tells Claude to customize them to what it just produced. The lawyer picks the option.